A wealth adviser preparing for a client call sees that one competitor in a valuation comparison has no forward-looking multiple, while the others do. She wants to explain the gap. The report was produced by the earnings-preview-single skill in the S&P Global plugin, in Anthropic's financial-services repository, and the measure is NTM P/E, a price-to-earnings ratio on the next four quarters of expected earnings per share (EPS). The skill divides the latest price by NTM EPS, which is the sum of the next 4 quarterly consensus mean EPS estimates from `consensus-eps.csv`; all four `consensus_mean_eps` values are added for each ticker. A peer with fewer than 4 forward quarters available has its NTM P/E marked "n/a". The appendix notes which 4 quarters were summed. In the skill's sample for ticker D, an `ntm_eps` of 3.56 is built from `Q4_2025(0.88)+Q1_2026(0.72)+Q2_2026(0.91)+Q3_2026(1.05)`.